**The demo agents only sleep and say hello. How do I give them tools that do real work?**

Two changes per tool. In the Claude Cookbook recipe "Async multi-agent orchestration" (June 2026, Python SDK), add your tool definition to the `tools` argument of `run_agent`, and add a handler under the tool's name in `extra_dispatch`. The recipe's own `sleep` tool is the template. `SLEEP` is the definition (name, description, `input_schema`), and `BASE_TOOLS` holds the messaging tools:

```python
async def dispatch_sleep(block) -> str:
    s = int(block.input["seconds"])
    await asyncio.sleep(s)
    return f"slept {s}s"

# arguments to run_agent
tools=[SLEEP, *BASE_TOOLS],
extra_dispatch={"sleep": dispatch_sleep},
```

Write your handler the same way: an async function that reads `block.input` and returns a string.